**`access_via` on `claude_security_scan_project_ownership_transferred`**

On this Claude Compliance API activity, which records a Claude Security scan project changing owner, `access_via` says how the actor was authorized:

- "owner": the scan project's owner before the transfer
- "organization_admin": an administrator of the organization's security scanning
- "organization_capability": one of the organization's all-projects capabilities, such as "Manage all projects", which apply to every project in their workspace
- "unspecified"

The field is absent when no project relationship was involved. Unlike `access_via` on `claude_security_scan_project_asset_updated`, it has no "member" or "organization_share" value.